Samir tracks yield for a family office. Its wallet has deposits in a lending market and a pool that has earned rewards, and he asks where a DeBank comparison gets each number and how the entries are named.

The tres-asset-balance-validation skill in the TRES Finance plugin for Claude Code reads these from DeBank's `all_complex_protocol_list` endpoint, which returns LP, staking and lending positions. For each protocol, it goes through the `portfolio_item_list` and extracts two lists: `asset_token_list` for supply tokens and `reward_token_list` for rewards.

Each position is labeled with the protocol `name` and the item `name`, for example "Lending" or "Liquidity Pool". Samir's deposits thus come from `asset_token_list`, his earned rewards come from `reward_token_list`, and the label tells him both the protocol and the kind of position. The skill then compares these tokens with the positions recorded in TRES Finance.